Calling a client-side tool `grep` or `web_search` in Claude Managed Agents gets the request rejected with a 400, since those names belong to built-in agent tools. The same error meets any custom tool name that starts with `mcp__` or `ant__`. Some agents may already have a tool with the second prefix stored. For them, a new session that would use the tool is refused (400), and an update goes through only if its `tools` array leaves the `ant__` tool out.